One click per turn is slowing down a print shop's automation. Claude operates a desktop layout application by looking at screenshots, and setting up a single job takes dozens of round trips through an integration built on `computer_20251124` with a beta header.

On August 19, 2026, the computer use tool came out of beta on the Claude API as the `computer_toolset_20260801` toolset. It needed no beta header and added batch actions, meaning several actions in one turn. It also enabled `zoom` by default and allowed per-member configuration through `configs`. It was available for Claude Fable 5, Claude Mythos 5, Claude Opus 5, Claude Sonnet 5, and Claude Opus 4.8.

The upgrade is more than a renamed tool, because it changes the request shape and the tool handling in the shop's code. Earlier beta versions remained available, so the existing integration could keep running while the migration was written.